Claude Managed Agents reach external systems in three ways: direct API calls, CLIs and MCP. A CLI lets the agent drive an existing command-line tool directly through a shell. Anthropic describes this route as a fast, lightweight integration path, and environment variables stored in vaults let those tools authenticate.